After importing memories from another AI service, a person may notice that some personal details with no connection to work are missing from what Claude kept. The reason is the design of Claude's memory, which concentrates on work-related topics so that Claude is more useful as a collaborator. Anyone who wants a particular detail remembered can ask Claude in a chat to add it.